An auction house uses a C# service to have Claude write catalogue descriptions. A few lots come back without one, and the cataloguers see only a red "failed" badge. They want to know whether Claude declined the lot, and on what grounds.

The Claude API response already holds that answer. In the Anthropic C# SDK, a declined request returns with `StopReason` equal to `"refusal"`, and such a response includes a structured `StopDetails` object. Its `Category` classifies the refusal, and its `Explanation` describes it. The badge can show both values, read as `details.Category?.Raw()` and `details.Explanation` once `response.StopDetails` is bound to a variable named `details`.

Nothing further happens automatically. Refusal fallbacks, which let another model serve a declined request, are opt-in. Until the developer enables them, a refused lot description simply stops at the refusal.